# Troubleshooting: a changed host is absent from `endpoint_changes`

**Context.** The `claude_desktop_deployment_configuration_updated` activity in the Compliance API feed (`GET /v1/compliance/activities`) is recorded when an administrator creates or replaces the organization's Claude Desktop deployment configuration.

**Symptom.** The administrator edited a setting that contains host names, yet the activity's `endpoint_changes` array has no entry for it.

**Cause.** The array is limited to endpoint settings: the inference endpoint, identity provider endpoints, the telemetry collector, managed MCP servers, and organization-wide and per-group banner links. Each entry has a `setting` path, a `previous_host` and a `host`. Host lists that are not URLs do not count as endpoint entries.

**What to check.**

1. *Was it the workspace egress allowlist?* Look in `local_execution_settings_changed`, which is where a change to that list is reported. That array gives setting paths and never the values.
2. *Was it the extra sign-in redirect referrer hosts?* These are not reported, so no field of the activity shows the change.
3. *Was the endpoint left as it was?* After the first version, an endpoint setting appears only when the update added, changed or removed its value.

**The opposite symptom.** If `endpoint_changes` seems to list every endpoint, check whether `version` is 1. On the configuration's first version, the array includes each endpoint setting that the configuration states.

**A limit on what the feed can answer.** The activity records the resulting provider, status and version, the changed endpoint settings with their earlier and later host names, the changed settings that run or read something on members' machines, and the changed non-URL provider, project, account or client settings. The configuration content is not part of the record, so the activity can show that the egress allowlist changed but not which hosts it now holds.